**Surely no `thinking` field means no thinking?**

*A teammate deleted the `thinking` parameter from our Claude Sonnet 5.6 requests to turn thinking off. I've always understood it as opt-in. Did that work?*

It did not. On Claude Opus 5 and later and Claude Sonnet 5 and later, a Claude API request with no `thinking` parameter gets adaptive thinking, the same mode that `thinking: {type: "adaptive"}` selects. This TypeScript SDK request therefore runs with adaptive thinking:

```typescript
const stream = client.messages.stream({
  model: "claude-opus-5-6",
  max_tokens: 64000,
  messages: [{ role: "user", content: "Plan a database migration" }],
});
```

An explicit off switch won't help on your model either. Claude Sonnet 5.6, like Claude Opus 5.6 and Claude Opus 5.5, accepts only adaptive thinking and returns a 400 error for `disabled` or `budget_tokens`.